`client.Beta.Organization.ServiceAccounts` is the beta service in the Anthropic Go SDK for an organization's service accounts. Its five methods work under `/v1/organizations/service_accounts`:

- `New`: POST /v1/organizations/service_accounts
- `Get`: GET /v1/organizations/service_accounts/{service_account_id}
- `Update`: POST /v1/organizations/service_accounts/{service_account_id}
- `List`: GET /v1/organizations/service_accounts
- `Archive`: POST /v1/organizations/service_accounts/{service_account_id}/archive

`New`, `Get`, `Update` and `Archive` each return `*anthropic.BetaServiceAccount` and an `error`. `List` is the exception, since it returns `*pagination.PageCursor[anthropic.BetaServiceAccount]`.